**Requests from one Slack channel started going out without our Claude Tag Bundle credential right after I added an allow entry for the same host. Other channels are fine. What happened?**

You now have an allow entry and a credential matching the same requests. Such a request usually gets the credential, which explains the healthy channels, but in some channels it can go out without it. Channels with channel-only access are one example: they can't use credentials from their workspace or a wider level. A matching credential already lets a request through Agent Proxy when no block entry matches at its level, so don't add allow entries for requests that a credential covers. Remove the overlapping entry with `DELETE /domains/{domain_id}` in the Claude Tag API, a beta open only to Claude Enterprise organizations.